**Who owns what: a responsibility map for Claude Enterprise MCP tunnels**

Putting a private Model Context Protocol (MCP) server in front of claude.ai members involves four parties. This map assigns each job to one of them.

**Anthropic** decides whether the feature is on. It enables MCP tunnels per organization, and nobody inside the organization has a switch for it in claude.ai. The organization must be on the Enterprise plan and must ask its Anthropic account team, quoting the organization ID from **Organization settings > Organization and access**. Some compliance configurations make tunnels unavailable.

**The Owner** acts first and last. The opening move is creating the tunnel and its tokens under **Organization settings > Tunnels** (`https://claude.ai/admin-settings/tunnels`). The closing move, once the stack is running, is adding a connector under **Organization settings > Connectors**.

**The infrastructure team** works between those two moves. It takes the tokens and runs the tunnel stack inside the network. The stack is a few containers from Anthropic's published images, and a typical install has `tunnel-client`, `mcp-proxy` and `setup`. A team deploying to Kubernetes uses Helm, and a team deploying to a Linux host uses Docker Compose.

**The MCP server's developers** keep two duties that the tunnel does not take over:

- *Authentication.* The tunnel doesn't check who the caller is, so each server should require OAuth. Where the authorization server is itself private, OAuth sign-in can be configured to go through the tunnel.
- *Repeatable tools.* A call through the tunnel can be interrupted, so any long-running tool should be safe to run a second time.